**Q: My script for searching Claude model tiers and effort levels removes a cell from the list as soon as its projected cost exceeds the current best. Any problem with that design?**

Mark those cells as deferred instead of removing them. In an eval-driven model × effort cost walk, pruning is calibrated deferral, not deletion. A cell is set aside because its projected cost is not under c*, the cost of the incumbent (the current passing cell), and it is re-admitted if the projections recalibrate. Projections do shift: in one measured case an estimate built on a higher-effort token profile read 2.8× too high, and the effort-matched version came in cheaper than the incumbent. Keep pruned cells in a deferred list and compare them with c* again whenever your token profiles are updated.